**A mid-session plan change and Claude Code's security mod**

Suppose a person signs in differently during a Claude Code session, or an `apiKeyHelper` shows up in their settings, so the plan reads differently at the next reload. The organization security mod remains in place regardless. Whether the plan, the machine's managed settings or the HIPAA mod seated it, the seat lasts until the session is over. What can still change it at any reload is the organization's `prependPlugins` list in managed settings, with an exception for Cowork cloud sessions that ask their organization for its managed settings. This behaviour belongs to the built-in mod `sec-default`.